**What `.claude/hillclimb/<flow>/` must contain**

`.claude/hillclimb/<flow>/`, the flow directory of a `/claude-api hillclimb` run, has to support every number behind a variant recommendation for a Claude-powered app without the chat history. The user verifies those numbers from `report.html`, `narrative.md` and the `vN/` files. Per-row metrics belong on the result rows, in the status table and in the report. Aggregates computed across cases, such as inter-rep consistency, belong in a per-variant comparison table in `metrics.md`, which the full viewer renders.